Priya maintains a pull-request review Plugin that her company's engineers use through Claude. She has rewritten one of its skills and wants the change to reach the existing Plugin without creating a second one beside it.

The Claude Plugins API has an endpoint for this, Create Plugin Version: `POST /v1/organizations/plugins/{plugin_id}/versions`. It adds a version to an organization-owned Plugin from uploaded files. The `plugin_id` path parameter is the Plugin's ID, which carries the prefix `plugin_`.

```bash
curl https://api.anthropic.com/v1/organizations/plugins/$PLUGIN_ID/versions \
    -H 'Content-Type: multipart/form-data' \
    -H 'anthropic-version: 2026-10-21' \
    -H "Authorization: Bearer $ANTHROPIC_API_KEY" \
    -F 'files[]=@/path/to/file'
```

The key must be an Admin API key with the `write:plugins` scope, and the Plugin must sit in a `manual` marketplace. The Plugins API is available to Claude Enterprise organizations only.